A biotech analyst wants the odds that a rival's trial succeeds. At launch she allows web search, but she has no connector to the trial registry and does not allow web fetch. She asks where the trial facts will come from.

Her run uses the Clinical Trial Forecast skill, which estimates the probability that a registered trial meets its goal. Its sources reference, `clinical-trial-forecast/reference/sources.md` in Anthropic's anthropics/life-sciences repository, covers this case. When a run has no registry connector and no web fetch but may use web search, registry facts come from web search results instead, "as well as they can." This route applies only under those conditions. Everything built this way is marked, and the forecast report says so, which lets her tell search-derived facts apart from true registry data.